**Reading token claims or resetting OAuth in the terminal Inspector**

To see what an access token's claims decode to for an HTTP or SSE Model Context Protocol server, select the server and press `a`. From there, `x` flips the **Use DPoP** toggle and `s` runs **Clear OAuth State**. Be aware that clearing drops a live connection as well. These controls and the OAuth state display make up the Auth tab of the MCP Inspector TUI.